A general counsel at a private company hears from a friend in private practice about keeping a separate folder for each client, and wonders why her own setup never offered it. In the corporate-legal plugin from Anthropic's claude-for-legal repository, matter workspaces, which keep one client's context separate from another's, are off by default. In-house users have a single client, so the plugin works from practice-level context alone, and in the skill's words they "never see this." Her friend had them because the plugin turns them on during the cold-start interview, the first-run setup, for users in private practice. The second way to enable them is to edit the `## Matter workspaces` section of the practice-level CLAUDE.md, the plugin's practice profile, which is stored at `~/.claude/plugins/config/claude-for-legal/corporate-legal/CLAUDE.md`.